# Design note: the controls around Claude Code subagents (versions 2.0.28 to 2.0.43)

A subagent is an agent that Claude Code's main agent hands work to, and a custom agent is one that a user defines. This note sorts the controls added in October and November 2025 by where they take effect.

## Decisions left to Claude
Version 2.0.28 (October 27, 2025) introduced a Plan subagent for plan mode. It also allowed Claude to choose to resume subagents and to pick, dynamically, the model that its subagents use.

## Decisions written into the agent definition
- `disallowedTools` came in version 2.0.30 (October 30, 2025) as a field for blocking tools explicitly in a custom agent definition.
- `permissionMode` was added for custom agents in version 2.0.43 (November 18, 2025).
- A skills frontmatter field, also from 2.0.43, declares which skills auto-load for a subagent.

## Observation through hooks
Hooks are logic tied to named events. The end of a subagent's run became easier to trace in version 2.0.42 (November 15, 2025), when `SubagentStop` hooks gained `agent_id` and `agent_transcript_path`. Version 2.0.43 then added the `SubagentStart` event, along with `tool_use_id` on the `PreToolUseHookInput` and `PostToolUseHookInput` types.

## Discovery
Since version 2.0.28, the discovery of subagents has not respected .gitignore, and the same change covered custom slash commands and output styles. A design therefore cannot count on a .gitignore entry to keep a subagent definition from being found.

## Version floor
A setup that combines `disallowedTools`, `permissionMode`, auto-loaded skills and both subagent hook events needs Claude Code 2.0.43 or later.